`claude plugin marketplace add anthropics/claude-plugins-official` registers Anthropic's official plugin marketplace with Claude Code from the shell. A script needs it on a machine where nobody has opened an interactive Claude Code session yet, because the official marketplace isn't registered there. The script runs it before installing any plugin from that marketplace:

```bash
claude plugin marketplace add anthropics/claude-plugins-official
claude plugin install commit-commands@claude-plugins-official
```